For a laundromat chain's machine-monitoring program, a developer has code that captures the screen as a base64 PNG and code that reads the pointer position. What is missing is the shape in which to hand both to Claude (`claude-opus-5-6`).

The computer toolset, in beta in the TypeScript and Python SDKs, defines a result type for each. In a TypeScript subclass of `BetaAbstractComputerToolset20260801`:

```typescript
protected override async screenshot(
  ctx: BetaToolsetCallContext,
  input: BetaComputerScreenshotInput
): Promise<BetaScreenshotResult> {
  return { data: await this.display.pngBase64(), mediaType: "image/png" };
}

protected override async cursor_position(
  ctx: BetaToolsetCallContext,
  input: BetaComputerCursorPositionInput
): Promise<BetaComputerCursorPositionResult> {
  const { x, y } = await this.display.cursor();
  return { x, y };
}
```

`this.display` is the developer's own desktop wrapper. Claude reads the screenshot as one image block and the cursor as `X={x},Y={y}`. The coordinates it sends afterward are pixel positions in that returned image. TypeScript spells the field `mediaType`, while Python uses `media_type`.